A building maintenance agent is set to hold Claude's reasoning for two replies, and its developer wants to predict what survives. A tenant reports a leak, and Claude answers with reasoning. The tenant says thanks, and Claude answers without any. The tenant then asks for a plumber, which sets off several tool calls.

The setting is thinking block clearing, part of the context editing beta on the Claude API (header `context-management-2025-06-27`):

```python
{"type": "clear_thinking_20251015",
 "keep": {"type": "thinking_turns", "value": 2}}
```

The count includes the assistant turn in progress and turns that have no thinking blocks. A user message made up only of `tool_result` blocks continues the current turn, and any other user message begins a new one.

The plumber request is therefore one turn across all its tool calls. The short reply takes the second slot, so the leak reasoning is cleared. A value of 3 would keep it.